Fatima maintains a Python research assistant and wants Claude to ask her code for more tools. She assumes this needs some special kind of definition.

It doesn't in the Claude Cookbook recipe "Tool search with embeddings" (November 24, 2025). There, `tool_search` is an ordinary custom tool with a name, a description and an `input_schema`. The string `query` is required and describes the kind of tool needed. The number `top_k` is optional and sets how many tools come back, 5 by default.

```python
TOOL_SEARCH_DEFINITION = {
    "name": "tool_search",
    "description": "Search for available tools that can help with a task. Returns tool definitions for matching tools. Use this when you need a tool but don't have it available yet.",
    "input_schema": {
        "type": "object",
        "properties": {
            "query": {
                "type": "string",
                "description": "Natural language description of what kind of tool you need (e.g., 'weather information', 'currency conversion', 'stock prices')",
            },
            "top_k": {
                "type": "number",
                "description": "Number of tools to return (default: 5)",
            },
        },
        "required": ["query"],
    },
}
```

Her own handler then performs the search.